**Sharing and trusted-device limits after connecting a computer**

Connecting a computer to a Claude Code cloud session places two limits on that session. It can't be shared, and it opens only on trusted devices. As a result of the second limit, a browser or Desktop app that isn't trusted yet can ask you to sign in again. Disconnecting the computer lifts neither limit, as both stay on the session afterward.